An IT administrator at a small architecture firm keeps an inventory of every add-on his colleagues connect to Claude, and for each one he records the exact operations it exposes. A project lead has asked to add a meeting-transcript plugin, so he needs its complete list.

The plugin is Tactiq, which lets users search, read and summarise Google Meet, Zoom and Microsoft Teams meeting transcripts and summaries from Claude. Its Claude marketplace listing names nine tools:

```
expand_transcript_excerpt
get_generation_status
get_meeting
get_meeting_artifact
get_transcript
get_transcript_excerpts
list_meeting_artifacts
list_recent_meetings
search_meetings
```

Sorted by prefix, five of the names begin with `get_`, two with `list_`, one with `search_` and one with `expand_`. Three names refer to transcripts: `get_transcript`, `get_transcript_excerpts` and `expand_transcript_excerpt`. Two refer to meeting artifacts: `get_meeting_artifact` and `list_meeting_artifacts`. He copies all nine into the inventory under Tactiq.